A ski-resort chatbot keeps two settings in its config file, one URL for "key mode" and an empty one for "token mode", because its author assumed that a different login method would need a different address.

One setting is enough. Claude in Microsoft Foundry accepts API keys and Microsoft Entra ID tokens, and both methods use endpoints of the same shape:

```
https://{resource}.services.ai.azure.com/anthropic/v1/*
```

Here `{resource}` is the name of your Foundry resource, the object that holds security and billing configuration. With a resource named `example-resource`, the host is `example-resource.services.ai.azure.com`. What changes between the methods is the credential: an API key travels in the `api-key` or `x-api-key` header, while an Entra ID token goes in `Authorization: Bearer {TOKEN}`.